`Authorization: Bearer $ANTHROPIC_API_KEY` is the header that authenticates a curl request to `GET /v1/organizations/analytics/artifacts`, the Get Artifact Activity endpoint of the Claude API. It passes the API key as a bearer token, taken from the `ANTHROPIC_API_KEY` shell variable. Not every key qualifies: this endpoint requires one with the `read:analytics` scope.

```bash
curl -G https://api.anthropic.com/v1/organizations/analytics/artifacts \
    -H 'anthropic-version: 2026-10-21' \
    -H "Authorization: Bearer $ANTHROPIC_API_KEY" \
    -d 'date=2026-09-01'
```